Opening the eval report for her Claude-powered flight-rebooking agent, an engineer expects to read each conversation with its tool calls laid out on the page. What she gets is a table and some links.

That is the output of `build-report-lite.mjs`, the lite report builder in the Claude API skill. It writes one static `report.html` containing a summary per variant (each version of the app being compared), a sortable per-case table showing the primary metric per variant, split, tags and prompt, and a link to each trace file. It inlines no transcripts and draws no charts.

The richer view belongs to the full builder, `build-report.mjs`: every metric's score, side-channel columns, click-through transcripts with rendered tool calls and attachments, per-round diffs and trend charts. That builder is usually absent because it is not extracted with the skill, so with the lite report she reads conversations by opening the linked trace files.